Why might a file still exist after its claude.ai chat is gone? In the unified Claude experience there are two stated reasons: a different chat or project in the same organization uses it, or Claude delivered it before October 8, 2026, in which case the deletion method makes no difference. Apart from these cases, almost all files that Claude gives a user go with the chat. Tracing leftovers is hard afterward, because no Compliance API endpoint (Claude Enterprise only) lists them by a deleted chat.